A site reliability engineer already watches her services on one set of dashboards and wants the coding agent's usage and spending to appear there too. A colleague on the security team would like its logs in the system where he reviews other events.

Claude Code has a route for each. With OpenTelemetry, it exports session, token and cost metrics to an organization's observability stack, which covers the engineer's dashboards.

The security colleague would use the Compliance API, which is available on Claude Enterprise. It lets a team pull activity and audit logs into a SIEM (security information and event management system). It also lets security teams pull Claude Code session records from the CLI and the desktop app for audits and eDiscovery.